Access to sysVI (System Variational Inference) may differ between scvi-tools versions, so users should consult the scvi-tools documentation for the current API. True sysVI would be configured with `scvi.model.SysVI.setup_anndata(...)`, provided the installed version offers it. The code that actually runs treats system as a covariate and sample as the batch within each system, using plain SCVI:

```python
scvi.model.SCVI.setup_anndata(adata, layer="counts", batch_key="sample", categorical_covariate_keys=["system"])
```

That is how the training step of the sysVI workflow is written in the scvi-tools skill of Anthropic's bio-research plugin.